An `if` value on a Claude Code hook handler, which filters by tool name and arguments, is not the place to list several tool names. Covering both the `Edit` and `Write` tools for TypeScript files takes two separate handlers, each carrying its own `if`: `"Edit(*.ts)"` on one and `"Write(*.ts)"` on the other. The alternative is to select the tools one level up, in the `matcher` field, where pipe alternation is supported.

```json
{
  "matcher": "Edit|Write",
  "hooks": [
    { "type": "command", "if": "Edit(*.ts)", "command": "prettier --write ..." },
    { "type": "command", "if": "Write(*.ts)", "command": "prettier --write ..." }
  ]
}
```